**Q: How would I know if Code Review ignored our REVIEW.md? I've always assumed that it gets applied to every pull request.**

It isn't applied in every case, and the check run tells you when it wasn't. Claude Code 2.1.285 (September 29, 2026) improved the Code Review check run to say when a repository's REVIEW.md wasn't applied. Two example situations came with that change: a very large pull request, and a REVIEW.md that is a symbolic link. They were given as examples, so treat the check run's message as the thing to go by. When a review seems to disregard your REVIEW.md, read the Code Review check run first, then look at the pull request's size and whether the file is a symlink.